**Q: I'm going through the Webex integration for Claude and care mostly about the video side. What are the Vidcast tools called?**

The Webex Suite MCP, listed in the Claude marketplace as Webex for Claude, has five tools for Vidcast video content:

- `vidcast-get-video-highlights`
- `vidcast-get-video-transcript`
- `vidcast-list-my-videos`
- `vidcast-list-shared-with-me`
- `vidcast-search-videos`

Their names line up with the Vidcast features that the listing describes: browsing your own videos, finding content shared with you, searching across org-wide Vidcasts, and getting transcripts or highlights from any video. All five carry the `vidcast-` prefix, which sets them apart from the integration's sixteen other tools, whose names begin with `webex-`.